**Q: I'm a designer, not a coder. Did Anthropic's design team find Claude Code useful before any development started?**

Yes, and Anthropic called that use unexpected. According to its July 24, 2025 article "How Anthropic teams use Claude Code", the Product Design team used the agentic coding tool to map out error states, logic flows and system statuses. The mapping let them identify edge cases while still designing, rather than discovering them once development was under way. Anthropic reported two results: the quality of the team's initial designs improved, and the team saved hours of debugging later on.